Extra fields are not allowed by the `outputSchema` that a tool advertises under v2 of the MCP TypeScript SDK. To keep a tool's `structuredContent` (the structured data it returns) within the declared shape, Anthropic's mcp-builder skill recommends, in its SDK v2 guide for Node/TypeScript servers, producing that data by running the upstream response through the schema. The same step checks that the upstream data is valid. For a raw user record held in `raw`, the guide's illustration is this call on a schema named `UserSchema`:

```typescript
UserSchema.parse(raw)
```